**`includeGitInstructions` (Claude Code setting)**

`includeGitInstructions` is a Boolean that decides whether Claude Code gives Claude its two pieces of git context: the built-in commit and pull request workflow instructions, and the git status snapshot (branches, `user.name`, `git status` output, recent commits). It defaults to `true` and is valid in user, project, local, or managed settings. A value of `false` removes both pieces, which suits people who use their own git workflow skills.

```json
{
  "includeGitInstructions": false
}
```

For a single session, `CLAUDE_CODE_DISABLE_GIT_INSTRUCTIONS` takes precedence over the key.